**Troubleshooting: Claude is on or off in an unexpected Slack conversation**

These entries apply after an organization has turned off the **Enable Claude Tag in Slack** default. Fixes use the Claude Tag API, a beta for Claude Enterprise organizations that manages Claude's settings in Slack.

*Claude went quiet in a channel that a team uses daily.* Disabling the default reaches active channels too, which is why approved channels should be enabled beforehand. Set up the channel with `enabled` (`Enabled` in C# and Go) as `true`. If it was already set up, its other settings are kept.

*Someone invited Claude to a new channel and it doesn't respond.* This is the intended result. A channel that Claude joins later inherits the default, and the default is off.

*Claude stopped answering in a group direct message.* The off-by-default steps apply to group direct messages as well as channels.

*An approved channel shared across a Slack Enterprise Grid lost Claude.* The same steps might turn Claude off in such a channel, even though it was approved.

*Claude still answers in one-to-one direct messages.* The off-by-default steps don't cover them. The Claude Tag guide "Limit Claude Tag to specific channels" (https://claude.com/docs/claude-tag/admins/restrict-access#limit-claude-tag-to-specific-channels) handles both one-to-one messages and a Grid's shared channels.

*Claude still answers in an unapproved channel.* Check whether that channel or its workspace stores `enabled` as `true`. Clearing those stored values is part of the procedure.